A shop's estimator is working a batch of quote requests on a laptop where the CAD connection has never been set up, and she worries the whole quote will stall at the modelling stage. In the Claude for Manufacturing plugin, the rfq-to-quote skill is written so that it does not. Step 7 is the design step, which normally builds an internal estimating model of the customer's part in Fusion. When Fusion is not connected, step 7 changes shape and puts one line on the internal sheet: "Fusion not connected — no model built." The quoting chain then runs to completion. One pause remains: Gate 3, step 8, where the estimator confirms or corrects what the hours will be derived from. A missing Fusion connection does not remove that stop.